Rafael has just inherited a crypto fund's accounting from a colleague who left. Nobody documented how transactions get assigned to ledger accounts, and he needs a readable picture of what is configured before he changes anything.

The `tres-erp-rule-suggestions` skill from the TRES Finance plugin for Claude Code produces one in its first step, a file called `existing_rules.txt`. It has Claude run this query against Tres Finance:

```graphql
query {
  erp(limit: 1) {
    results { id customRules defaultRule }
  }
}
```

The `customRules` field returns full structured rule objects, and `defaultRule` comes back alongside it. Claude is to write each rule with three things: its name, a summary of its conditions, and its account assignments. Rafael finds the file in `data/<org_name>/` in the working directory and can read through his predecessor's rules there.